New to an immigration clinic, a student has studied statutes and court opinions in class but is unsure where agency rules fit into her research.

The roadmap built by the `research-start` skill, in the legal-clinic plugin of Anthropic's anthropics/claude-for-legal repository, includes regulatory and administrative sources where they apply, and it singles out immigration as the area where this especially matters. The skill's template lists agency regulations at the relevant CFR cite area, followed by agency guidance or policy manuals, which it notes are "often more current than regs." For immigration it names two items: the USCIS Policy Manual and BIA precedent decisions.

As with the rest of the roadmap, these are unverified leads. She uses them to know where to look and confirms for herself what is current and applicable.